**The session was interrupted, yet the tool ran**

Someone opens an approval prompt for a Claude Managed Agents custom tool call. Meanwhile the session is interrupted, which closes that call. The person clicks approve, and the client executes the tool regardless. This happens when the client does nothing beyond the basic order of confirming, running and reporting, that is, `user.tool_confirmation`, then execution, then `user.custom_tool_result`. The order is correct, but it contains no test for a closed call. Running only after the stream echoes your `allow` supplies that test.